Some unfinished Claude API responses need nothing from your own tools. The final block may be a `server_tool_use` call that the API has yet to run, but no client `tool_use` block is waiting on an answer from you. The way forward is to send the assistant content back unchanged in the next request. The `stop_reason` that marks this case is `pause_turn`.